The code behind a vinyl record marketplace submits 12,000 listings to Claude for genre labels as one background job, then tries to read the labels on the very next line. It finds nothing, and the developer suspects a bug.

Nothing is broken. With the Message Batches API, submitting requests creates a Message Batch, a group of Messages requests that is then processed asynchronously. The answers come later, and the way to get them is polling, which means checking the batch's status repeatedly.

Results become accessible at one of two moments, whichever arrives first: when all messages in the batch have completed, or when 24 hours have passed. Most batches finish within 1 hour. The developer splits the code in two. One step creates the batch. A second step polls its status and retrieves the genre labels once processing has ended.